A plant controller is eager to get her finance system linked up today. She has the login in front of her and offers to paste the username and password into the chat so Claude can get going.

The `custom-connector` skill in the Claude for Manufacturing plugin never accepts a credential in conversation. Under its rules, credentials come from the customer's IT team through a secure path, and they never go in a skill file, a prompt, or the chat. Its quick-start workflow states the rule in one line: "Handle credentials narrowly. They never enter the conversation." For the controller, the next step is to bring in her IT team and have them supply access that way. In the conversation she can still give what the skill does ask for: vendor, product, version, cloud or on-prem, who administers the system, and what data she needs.